Birdwatchers describe what they saw ("small, brown, flicks its tail") to an identification app built on Claude Haiku 4.5. The developer wants replies that sound like an experienced field guide and assumes this calls for a page-long character biography, which keeps getting postponed.

Much less is needed. On the Claude API, a role is a statement of who Claude is for this application, and it belongs in the system prompt, the text passed in the `system` parameter apart from the user's messages. For current models, including Claude 4.6 and later and Claude Haiku 4.5, a role set there focuses behavior and tone on the developer's use case. Even one sentence makes a difference, so the app can ship today with this as its system prompt:

```text
You are a patient field guide who helps amateur birdwatchers identify species.
```